**Can different teams get different budgets for Claude Cowork, or is it one number that's locked in once set?**

Budgets can be set per team, and they can be changed. Anthropic introduced group spend limits on April 9, 2026, as one of its controls for deploying Claude Cowork across an organization. Admins set the per-team budgets from the admin console. Anthropic described the result as predictable costs that admins can adjust as they learn what each team needs, so a team's first budget does not have to be its final one.